**Every citation from my Claude for Legal plugin has `[verify]` next to it. Am I right that this is because I haven't hooked up a research database?**

That's right. Claude for Legal plugins flag citations as unverified unless a research tool is connected, because without one every cite comes from training data rather than a current database.

How you connect one depends on where you work. In Claude Cowork, the desktop app, go to Settings → Connectors and add CourtListener. In Claude Code, the plugin already lists the research MCP in its config, and you'll be prompted to authorize it the first time a skill needs it.